**Why "You declined" is the wrong message after a failed approval**

Someone can return from the approval page unlinked without ever having said no: the wrong Claude account, an insufficient role or the app's own configuration can each be responsible. So in the Claude Platform OAuth linked billing beta, a developer rules out the app's **Who can link** and **Test users** settings first, then says only that linking didn't complete and asks the person to verify their account and organization role. Trying again takes a fresh pushed authorization request. This is the response to `access_denied`, which arrives on the redirect URI with the app's `state`.